**Experienced with OTel, so my instinct is to use it for all our Claude products. Can telemetry stand in for the Compliance API's transcripts?**

Only for two products, and it isn't the recommended route. The OpenTelemetry-based alternatives are Cowork's OpenTelemetry logging and Claude Code monitoring, available for Cowork and Claude Code respectively. For retrieving session content, Anthropic recommends the Compliance API.

The delivery models differ. OpenTelemetry logging pushes data to an OTLP collector, with the collector and storage run by you. The Compliance API's session endpoints are Anthropic-hosted and pull-based: you query and export over HTTPS with your existing Compliance Access Key. They also reach products such as Claude for Microsoft 365 (stable) and Claude Tag (beta), and are available only to Claude Enterprise organizations.